No organization's key lets sandbox code send events to a session or run or unpause a deployment once the restriction has reached it. Expect 400 with a key from the session's organization, and handle both 400 and 403 if the key comes from elsewhere. The rollout happens in stages beginning December 14, 2026, and it applies to Claude API calls made from `limited` cloud sandboxes in the Claude Managed Agents beta.